**Checking a second model before enabling async tools**

Adding the wait tool to a Claude Messages API request can turn a working request into a 400 error because of a model other than the main one. The same can happen when a running result or a late result from an async call enters the conversation. In those cases, support for async tools is also required of the model that gives advice. The value to verify is the `model` of the advisor tool.